**What seaborn settings give the initiating-coverage DCF heatmap its numbered, colored cells?**

A single `sns.heatmap` call does most of it. In Task 4 of the initiating-coverage skill from Anthropic's anthropics/financial-services repository, `df` is the DataFrame of share prices from the discounted cash flow (DCF) sensitivity analysis:

```python
sns.heatmap(df, annot=True, fmt='d', cmap='RdYlGn',
            cbar_kws={'label': 'Price per Share ($)'},
            linewidths=0.5, linecolor='white',
            ax=ax, vmin=35, vmax=95)
plt.yticks(rotation=0)
```

With `annot=True` and `fmt='d'`, every cell prints its price as an integer, and `cmap='RdYlGn'` colors it on a red-yellow-green scale. Thin white lines separate the cells. `vmin` and `vmax` fix the color range, with 35 and 95 being the values used for the sample data. The final line keeps the y-axis labels horizontal.